**Our plant already runs its ops dashboard in SharePoint. If we install Claude for Manufacturing, will it keep that page up to date for us?**

No, it will not write to that page. The Claude for Manufacturing plugin, in the `anthropics/claude-plugins-official` repository, covers this case in its guidance on command-center pages, which are the Sales, Quality, Operations and Supply Chain pages that its runs feed. That guidance, `shared/command-center.md`, acknowledges that some plants keep a genuine command-center page in SharePoint or a BI tool, and says: "The plugin still does not write to it."

You get the content instead. The plugin produces the page content, and a person at your plant pastes it into the SharePoint or BI dashboard. The plugin is a reference implementation that is not actively maintained.